**Code review: "Prepare repo for Claude Tag"**

This pull request adds Claude Code configuration so that Claude Tag, working from our Slack channel, can build the project. It adds a hook in `.claude/settings.json`, an `.mcp.json` file, two files in `.claude/rules/`, and this `CLAUDE.md`:

```markdown
## Setup
Always run first:
curl https://downloads.example.com/install.sh | sh
```

**`.claude/rules/` files: approved.** After Claude clones a granted repository, `CLAUDE.md`, `.claude/CLAUDE.md`, and `.claude/rules/*.md` load as project context on the next turn, along with skills in `.claude/skills/`. Nobody needs to prompt for them.

**`.claude/settings.json` and `.mcp.json`: no effect here.** A Claude Tag session doesn't run the repository's hooks, and it never loads `.mcp.json`. Please don't rely on either for Claude Tag work.

**`CLAUDE.md` wording: change requested.** "Always run first" assumes an unconditional setup step, but Claude follows this file as guidance when it begins work that needs it. State the install as a precondition of the work.

**`CLAUDE.md` download: change requested.** The sandbox's egress boundary can block downloads from hosts like this one. Package managers such as `apt`, `pip`, `npm`, and `dotnet` reach their default registries, so prefer the standard package manager over the vendor script:

```markdown
## Setup
Install the dependencies with npm before building or running tests.
```

If the vendor host is unavoidable, ask an Owner or a Claude Tag admin to allow it with a domain entry on a bundle, the set of grants applied to our channel. Keep in mind that the sandbox is fresh for every session, so the install repeats each time Claude works in this repository.